**Blaxel SDK skill: sandboxes only, or more?**

It does more than sandboxes. The `blaxel-sdk` skill, which ships in the Blaxel plugin on the Claude plugin marketplace, is described first as the skill to use when creating cloud sandboxes (microVMs) to run code, start dev servers and generate live preview URLs. Beyond that, it also covers deploying AI agents, MCP servers, batch jobs and Agent Drives. The plugin's other skill, `blaxel-cli`, overlaps in part: it deploys agents, sandboxes, jobs and MCP servers too, working from the command line through the `bl` CLI.